**Q: I figured that if I register a key named for vocabulary in `lesson.json`, the `k12-lesson-plan-creation` skill would format it as a vocab list automatically. Does it?**

It doesn't. Key names in the `shared` registry of `lesson.json` carry no special rendering, with a single exception: `standard`, which assembles `standard_code` and `standard_text` into the target-standard callout. Everything else is built by the author out of blocks. A vocabulary list, a misconceptions table and an exit-ticket sort are all examples of content composed that way, whatever their keys happen to be called. The skill, in Anthropic's anthropics/k12-teacher-skills repository, shows the patterns in `references/example_lesson.json`.